Suppose a wedding-planning agent offers to cancel the florist and the couple taps "no". The developer's draft handles this by sending back a fake tool output reading "refused by user". Claude Managed Agents has a proper way to say no. The cancellation is a custom tool, one that the client's code runs, and the request arrives as an `agent.custom_tool_use` event with `evaluated_permission` set to `"ask"`. On rejection, the Python client sends exactly one event, a confirmation whose `result` is `"deny"`:

```python
client.beta.sessions.events.send(
    session.id,
    events=[{
        "type": "user.tool_confirmation",
        "tool_use_id": event.id,
        "result": "deny",
    }],
)
```

The client does not run the tool, and it does not send a `user.custom_tool_result`, so the made-up output should be deleted. A result follows the confirmation only on the approved path. When nobody is watching the run to approve a paused call, `"deny"` is also the answer to give.